One beta header or two? Defining a tool in full inside a mid-conversation system message on the Claude API takes `inline-tools-2026-09-15`. Making that definition an MCP toolset takes the MCP connector's `mcp-client-2026-09-15` header in addition. In both cases, as introduced on September 22, 2026, the definition is written as `tool: {"type": "tool_definition", "definition": {...}}` and travels in a `tool_addition` block.